Suppose an administrator edits the config files of a Claude Enterprise MCP tunnel that runs on just one Docker Compose host, and members are making tool calls through it. With the ordinary deploy, new requests are not taken during a window that lasts until in-flight calls finish and a freshly created tunnel client has connected. To avoid that window, the old stack has to stay up while its replacement starts. That overlap comes from bringing up another Compose project in the same directory first and shutting down the original afterward, which is the procedure for applying a change with no gap. It works only if the install meets the procedure's four conditions.